**Q: I'm a product owner and our feature ideas keep dying before anyone decides on them. How would we bring Claude into planning step by step?**

Anthropic's article "The path to an AI-native SDLC: where and how to start" (December 17, 2026, by Louis Claxton, Reshmi Krishna and Bernard Park) suggests three maturity levels for the Plan stage. At Crawl, you draft a PRD (product requirements document) with Claude. At Walk, someone asks Claude to draft intent.md, a statement of what to build, using a governed skill, and you accept or close it. At Run, your product organization defines what an intent looks like and distributes that definition as a plugin. Claude drafts intent.md automatically, and it is merged into the git feature branch as Claude Code's source of truth.